**Q: I use the Claude SDK's refusal fallback middleware with fast mode requests. To slow the retry down I should put `"standard"` on each entry, correct?**

For client-side fallback, use `null` on each entry and not `"standard"`. Client-side fallback is the setup where middleware in the SDK resends a refused request to another model. A `null` speed removes `speed` from the retried request, so the retry runs at standard speed. In Python, `null` is written `None`:

```python
from anthropic import Anthropic, BetaRefusalFallbackMiddleware

client = Anthropic(
    middleware=[
        BetaRefusalFallbackMiddleware([{"model": "claude-opus-4-8", "speed": None}]),
    ],
)
```

With this client, a refused fast mode request moves to Claude Opus 4.8 at standard speed. Omitting the field is not equivalent, because an entry without `speed` retries at `"fast"`.